An admin of a linked Claude Console organization (one that sits under a Claude Enterprise parent organization) opens the Compliance page at `platform.claude.com/data-controls/compliance` and finds the **Compliance API** toggle locked on. That is expected in one case. Two features, Safety Cases and Access Transparency, need Anthropic's Compliance API, so self-service shutoff isn't available to any Claude Console organization with Enterprise Frontier Safeguards.